During a trial run of a music school's Mac lesson app, the piano teacher gets into the call but cannot be seen or heard, and she cannot share her sheet music. Wen, the contractor who built the app on the Zoom Video SDK, has to find out why.

This symptom appears as "Camera/mic/share unavailable" in the Video SDK macOS troubleshooting guide of the Zoom plugin, which lives in Anthropic's knowledge-work-plugins repository. The guide gives two lines of checks:

- "Check macOS privacy permission prompts and app entitlements."
- "Confirm device selection and active session state."

The first line points Wen to the operating system and the build: how the teacher answered the macOS permission prompts, and which entitlements the app carries. The second points inside the app: which device is selected, and whether the session is actually active.